**Q: I run Claude Code through a third-party provider with telemetry off. After updating, my session opened in auto mode, which I never chose. Is that a bug?**

No, it was a deliberate change. Claude Code 2.1.283 (September 25, 2026) changed interactive sessions on third-party providers, or with telemetry off, to start in the auto permission mode when no permission mode is configured. Either condition was enough.

You can still choose the starting mode: the `permissions.defaultMode` setting overrides this default. Version 2.1.284 (September 28, 2026) then widened the change, so that interactive terminal and VS Code sessions start in auto mode on every plan and provider when no permission mode is configured. There too, `permissions.defaultMode` takes precedence.